Someone maintaining a university computer lab wants one request in which Claude reads a software vendor's requirements page and checks a workstation. The current script makes two separate calls and glues the answers together.

The Claude API accepts both kinds of tool in a single `tools` array. Web fetch, a server tool that Anthropic runs, is declared with a versioned `type`. The shell helper is a client tool that the script runs, described by `name`, `description` and `input_schema`. With the Python SDK:

```python
tools = [
    {"type": "web_fetch_20250910", "name": "web_fetch", "max_uses": 5},
    {
        "name": "run_command",
        "description": "Run a shell command on this computer and return its output.",
        "input_schema": {
            "type": "object",
            "properties": {
                "command": {"type": "string", "description": "The command to run"}
            },
            "required": ["command"],
        },
    },
]
response = client.messages.create(
    model="claude-opus-5-6", max_tokens=4096, tools=tools, messages=messages
)
```

If Claude calls both in parallel, the fetch waits for the script's `tool_result` blocks.